An Owner in Claude Enterprise, meaning someone with the Owner or Primary Owner role, is the person who issues tokens for MCP tunnels. Working in claude.ai, the Owner creates connect tokens, which let a tunnel client connect to a tunnel, and setup tokens, which let the setup component manage the tunnel's certificate authorities. The Owner also picks how long each token lasts. Every token is valid for a single tunnel.